**Worked example: sorting Raindrop's tool names by verb**

A developer opens the Raindrop page in the Claude marketplace, claude.com/marketplace/plugins/raindrop-ai, where the tagline reads "Monitor your Agent". Raindrop says there that its MCP server, which supplies callable tools to a coding assistant, puts the user's whole Raindrop org in that assistant. To learn the eval, dataset, dashboard, annotation, and memory tools, the developer sorts them by their first word.

**Step 1: the `create_` tools.** For these objects there are five: `create_eval`, `create_eval_suite`, `create_dataset`, `create_dashboard`, and `create_memory`.

**Step 2: the `delete_` tools.** Three appear: `delete_eval`, `delete_eval_runs`, and `delete_memory`. An eval and a memory therefore each have both a create name and a delete name.

**Step 3: the `annotate_` tools.** The developer finds `annotate_dashboard` and `annotate_items`.

**Step 4: the verbs that appear once in this set.** `add_dataset_rows` names rows of a dataset, and `edit_dashboard` names a dashboard. `compare_eval_runs` refers to eval runs, the same object as `delete_eval_runs`. Eval labels appear in two names, `clear_eval_label` in the singular and `export_eval_labels` in the plural.

**Step 5: the count by object.** Regrouped, the fifteen names divide into seven for evals, two for datasets, three for dashboards, two for memory, and `annotate_items` for items. Raindrop's listing also names other tools, including ones for signals and for agents.